**Teardown script: what can be deleted and what only archived?**

*After a demo I want to clear out memory stores, deployments and dreams on Claude Models on Google Cloud (Anthropic managed). Same DELETE call for each?*

Only memory stores have one. A store gives you both options:

```text
POST   /v1/memory_stores/{memory_store_id}/archive   memoryStores.archive
DELETE /v1/memory_stores/{memory_store_id}           memoryStores.delete
```

Deployments and dreams have an archive permission but no delete permission. Use `POST /v1/deployments/{deployment_id}/archive` (`deployments.archive`) and `POST /v1/dreams/{dream_id}/archive` (`dreams.archive`) for those. Dreams is a research preview feature, and access must be requested.

Run the script under `roles/claude.user` or `roles/claude.admin`, which include all four permissions. `roles/claude.viewer` has none of them, so it would get HTTP 403 errors.